Siobhan operates an EKS cluster and notices that AWS calls from the pod running Claude Code's self-hosted Agent Proxy show up under the worker node's role. She never assigned the pod any permissions.

This is the fallback: when the pod has no role or other AWS credentials of its own and can reach instance metadata, the proxy uses the node's role. The fix in Kubernetes is to give the proxy's pod its own IAM role, through either EKS Pod Identity or IAM roles for service accounts (IRSA). Order matters if she plans an `identity: aws_credentials` entry, the secrets file entry that has the proxy sign sessions' requests as its AWS identity: the pod's role must be in place before she adds it. By default, sessions can make the calls that identity is permitted on the entry's hosts.